The `status` field of a Connector Request, in the beta Connectors API for Claude Enterprise, takes one of three values. It is `pending` while any member is waiting for a decision. Otherwise it shows the most recent decision, `approved` or `denied`, whether that was made through the API or in claude.ai. The field describes the requests and does not say whether the connector is enabled now.